Claude Code 101 is a course on Claude Academy that teaches Claude Code. Its lessons are arranged in four parts, in this order: "What is Claude Code?", "Your first prompt", "Daily workflows" and "Customizing Claude Code". The sequence moves from an introduction to the tool, through installation and a first prompt, to everyday working habits and finally to the ways of tailoring Claude Code.